A quality engineer named Tomasz already tracks corrective actions in his plant's BI tool. He worries that a second dashboard from the Claude for Manufacturing plugin will overwrite the figures his managers rely on. It will not. The plugin's live dashboards, defined in its `live-dashboard.md` file, are the plugin's own pages, and they live in the user's Claude account. They sit beside a plant's SharePoint or BI dashboard and never write into one.

For Tomasz, the relevant one is the Quality Register, which is published to his Claude artifact store on the first run and updated in place at the same URL on later runs. That store is his own Claude account, not Microsoft 365 and not a system of record. The page stays private until he shares it, and the plugin writes nothing into his BI dashboard.